Order matters when setting up work in the Claude Managed Agents beta. A session points at things that already exist, so the agent gets defined before the session does. Once the agent has an ID such as `agent_abc123` and an environment has an ID such as `env_abc123`, both IDs go into one request as `{"agent": "agent_abc123", "environment_id": "env_abc123"}`. Neither field can be left out. The call that defines the agent is CreateAgent, and the call that takes this pair is CreateSession, available in the Python and TypeScript SDKs as `client.beta.sessions.create`.